**Q: New to Claude Code's ultrareview. What code does it actually look at? I have work I haven't committed yet, including an edited `.env`.**

Ultrareview, the cloud review you start with `/code-review ultra`, has its own scope, separate from the local `/code-review`. It compares your current branch against the repository's default branch and also includes uncommitted and staged changes in your working tree. Your uncommitted work is therefore part of the review.

Files named like credentials or keys are handled separately. When such a file has uncommitted changes, `.env` and `*.tfvars` files for example, Claude Code follows the same rules it uses for uploading a local repository to a cloud session. Read those rules before launching the review with your edited `.env`. Running ultrareview requires a claude.ai account, among other requirements.